**I've been running Claude agents on Google Cloud for a while and the fleet keeps growing. Have Anthropic and Google Cloud put out anything on keeping watch over agents and locking them down?**

They have a webinar on that subject, titled "Claude on Google Cloud: Monitoring and Securing Agents at Scale". It is available on demand as part of "Build faster with Claude on Google Cloud", the technical webinar series from Anthropic and Google Cloud for developers who want to move from prototype to production. Each session in that series covers one specific implementation topic, and here the topic named in the title is monitoring and securing agents at scale. Sessions in the series include live technical demonstrations, implementation patterns and answers to top developer questions.